**Briefing for an app owner who is about to be asked for a yes**

Before `/claude-api hillclimb` edits your Claude-powered app, you will receive a plan without having to request one. The workflow raises an eval score (or lowers cost or latency) through repeated rounds of change and measurement, and it leaves your files alone until you clearly approve. The plan exists so that you can trust the loop to proceed and need not check on it every twenty minutes. It has a scope table, a choice about who applies changes, and an approach paragraph. The last two are covered here.

**The choice.** Ask yourself what the loop will be editing.

- For an internal tool description that nobody has reserved for human control, the default fits: the change is applied each round and you review the result.
- For customer-facing copy, for legal, medical or regulated content, or for anything you have said a human must own, take the alternative. You are shown every round's diff and say yes or no before it runs.

Your answer is saved in the loop's state file, `_state.json`. The default looks like this:

```json
{ "approve_each_round": false }
```

**The approach paragraph.** Expect a few sentences on how the loop will operate. One example describes a fresh analyzer reading the train traces, meaning transcripts of the cases used for iteration, and suggesting one change per round. That change is applied, the whole eval set runs again, and you get a status table. The example goes on to say which changes are big enough to deserve a round and which levers are tried early, and it caps the loop at 8 rounds.